A medical records auditor distrusts quotations produced by AI. She has seen tools cite a sentence that, on inspection, was a paraphrase found nowhere in the chart, and she wants to know how a citation gets verified.

The clinical-note-extract skill, in the healthcare plugin of Anthropic's anthropics/healthcare repository, answers this in its validation step. That step runs in the calling session after the workers finish, and it is deterministic, with no model judgment involved. Its first part is the span check. A span is the excerpt of note text cited for an extracted value. For every non-null field, validation confirms that the `span` appears verbatim in that note's source text and attaches `span_verified` to the field. A paraphrased quotation would fail this exact match, so the auditor can read the result for each value.